**Old system messages in the middle of the history**

*We insert `role: "system"` messages partway through Claude API conversations, and some turn-scoped messages have since been cleared. Should I tidy these out of the history so thinking blocks keep verifying?*

Leave them where they are. The preserved-thinking prefix check confirms that the conversation before a replayed `thinking` block is unchanged. Mid-conversation `role: "system"` messages pass it, and so do cleared turn-scoped messages, on the condition that they stay in place and are replayed verbatim. Their presence in the history is no problem for the check. Store them as sent and include them, with the same wording and at the same position, in later requests.